A calendar assistant displays Claude's reply as separate cards: one for a sentence of explanation, another for a tool call that books the meeting. The developer has been guessing where one card ends by watching for changes in the shape of the incoming data.

A Claude Messages API stream marks these boundaries explicitly. A response consists of content blocks, and each block has a `content_block_start` event, any number of `content_block_delta` events, and a `content_block_stop` event. Every block also has an `index`, which corresponds to its position in the final Message's `content` array.

The assistant can create a card on `content_block_start`, route each delta to the card with the matching `index`, and close it on `content_block_stop`. The card for `index` 1 is then the block at `content[1]`. Since "any number" includes zero, a card may close without receiving a delta.